# The OS identity broker in Claude Desktop on 3P

An organization that signs users in with Microsoft Entra ID may enforce Conditional Access policies that depend on the device being used. Claude Desktop on 3P can satisfy such device-based policies by running its Entra sign-in through the operating system's native identity broker, in place of a browser or device-code flow.

## What the broker is

The OS identity broker is the Microsoft sign-in component at the operating system level. Its form differs by platform:

- **Windows:** the broker is Web Account Manager (WAM), which ships with Windows 10 and later.
- **macOS:** two pieces supply the broker together, the Intune Company Portal app and the Microsoft Enterprise SSO plug-in.
- **Linux:** there is no OS identity broker, so brokered sign-in is limited to Windows and macOS.

## What a sign-in looks like

A brokered sign-in has three steps. First, the operating system displays its own account picker. Next, the user chooses a work account or signs in to one. Finally, the broker issues the token.

Two things are absent from that sequence. No web browser opens at any point, and Claude Desktop never handles the user's password. A user who expects a Microsoft login page in a browser tab sees the operating system's picker instead, and that is the normal behavior.

## Review questions

1. *Which component acts as the broker on a Windows 11 laptop?* WAM, since it is included from Windows 10 onward.
2. *Who issues the token?* The broker does.
3. *Can a Linux workstation use brokered sign-in?* It cannot, because Linux has no broker.